`endpoint_url` is a required string argument of the Anthropic Terraform provider's `anthropic_beta_telemetry_destination` resource. It holds the base URL of the collector's OTLP/HTTP endpoint, for example:

```terraform
endpoint_url = "https://gateway.example.com"
```

The URL must use `https` and must name a hostname, not an IP address. If a port is given, it must be 443. A query string, a fragment, or a username and password are not allowed, and the URL can be at most 2,048 characters long.